Working in a project board inside Claude, property manager Samuel noticed the board trying to pass a message to Claude. He chose **Always allow** to clear the question quickly. Now Claude acts on such messages without checking, and he wants the question back.

The board is the app of an interactive connector, a connector that displays its service's app in the conversation. When that app sends Claude a message, Claude acts on it only with the user's agreement. Samuel agrees either by allowing the message or by sending it himself from the message box. Selecting **Always allow** for an app's messages lets Claude act on later ones without asking, which explains what he sees. To make Claude ask again, he changes this under the connector's tool permissions.